The beta Archive a Memory Store endpoint for Claude Managed Agents on Amazon Bedrock can be called with the curl command below. It sends a POST with no request body, identifies the store by `$MEMORY_STORE_ID` in the path, and signs the request with AWS credentials. Running it archives the store, and that can't be undone.

```bash
curl https://bedrock.$AWS_REGION.amazonaws.com/anthropic/v1/memory_stores/$MEMORY_STORE_ID/archive \
    -X POST \
    -H 'anthropic-version: 2026-10-21' \
    -H 'anthropic-beta: managed-agents-2026-04-01' \
    --aws-sigv4 "aws:amz:$AWS_REGION:bedrock" \
    --user "$AWS_ACCESS_KEY_ID:$AWS_SECRET_ACCESS_KEY" \
    -H "x-amz-security-token: $AWS_SESSION_TOKEN"
```